**What comes with the Convertfile plugin for Claude? Just a link to a server?**

No, there are two components. The "What's included" list for the Convertfile plugin in the Claude marketplace shows both:

- **Convertfile**, a connection to `mcp.convertfile.io`.
- **`convertfile-conversions`**, which converts a picture, a sound or a text file with Convertfile and answers questions about file formats and conversions.

The server connection you had in mind is the first of these, and it carries the same name as the plugin. The second component is listed separately, with its own name and description.